Forcing a tool call and enabling extended thinking (`budget_tokens`) can't happen in the same Claude API request. The compatible settings are `auto` and `none`; the incompatible ones are `any` and a named tool, both of which count as forced tool use. All four are values of `tool_choice`, which the resulting 400 `invalid_request_error` mentions by name:

```text
Thinking may not be enabled when tool_choice forces tool use.
```